**Q: Sprint and Kanban board routes in Canopy: what's defined?**

Five routes cover them in the endpoint map of the Canopy build plan, found in the archived `anthropics/riv2025-long-horizon-coding-agent-demo` repository. Three handle sprints: `createSprint` is a POST and `listSprints` a GET, both at `/projects/:id/sprints`, while `updateSprint` is a PUT to `/sprints/:id`. Two handle boards: `getBoard` is a GET to `/projects/:id/board`, and `updateBoard` is a PUT to `/boards/:id` with an `UpdateBoardSchema` body.

```typescript
updateSprint:   { method: 'PUT',    path: '/sprints/:id',           body: UpdateSprintSchema,   response: SprintSchema },
getBoard:       { method: 'GET',    path: '/projects/:id/board',    response: BoardSchema },
updateBoard:    { method: 'PUT',    path: '/boards/:id',            body: UpdateBoardSchema,    response: BoardSchema },
```